**Can a Managed Agents session start with my data file already in place? Java SDK, file uploaded earlier.**

Yes. Add the file as a resource while building `SessionCreateParams`. The builder's `addResource(...)` method takes a `BetaManagedAgentsFileResourceParams` holding the uploaded file's ID and the path to mount it at:

```java
var session = client.beta().sessions().create(SessionCreateParams.builder()
    .agent(agent.id())
    .environmentId(environment.id())
    .asyncTools(BetaManagedAgentsSessionAsyncToolsEnabledParams.builder().build())
    .addResource(BetaManagedAgentsFileResourceParams.builder()
        .fileId(file.id())
        .mountPath("/data.csv")
        .build())
    .build());
```

Here `file` is the object returned by `client.beta().files().upload(...)`. The agent must exist before the session does: create it once with `client.beta().agents().create`, store its ID, and reuse that ID for each session instead of creating agents in the request path. The `environment` likewise comes from an earlier `client.beta().environments().create` call. All of these calls go through the beta namespace of the Anthropic Java SDK.